**Does the order in which I test speed-ups for a Claude API workload affect which ones look good?**

It shouldn't, and a measured latency search is built to prevent that. In such a search, where many changes are weighed on an eval, you settle caching and then sweep model, effort and thinking together. After the sweep, every other lever in the plan gets exactly one measurement, and each is compared with the baseline, meaning the current setup. None is compared with the pile of changes kept so far. A lever tested fifth therefore faces the same reference as the lever tested first, and the sequence can't decide the verdicts. How the changes behave together is measured later, when combinations of them run on the best configurations.